**Glossary: terms that define the availability of programmatic tool calling**

**Programmatic tool calling.** A Claude Platform feature that lets Claude call a developer's tools from code instead of making one model round trip per call. Only select Claude models support it, and the set changes with the platform.

**Supported platforms.** There are four: the Claude API, Claude Platform on AWS, Claude Models on Google Cloud (Anthropic managed), and Microsoft Foundry (hosted on Anthropic). A model has to be checked against the list of the platform in use.

**Anthropic managed / hosted on Anthropic.** These qualifiers identify the specific Google Cloud and Microsoft Foundry offerings that are listed for the feature. The two offerings support exactly the same models for it through the Messages API.

**Messages API.** The API behind `/v1/messages`, and the only one listed as offering programmatic tool calling.

**Managed Agents.** Programmatic tool calling is not available here, so an application built on Managed Agents cannot use the feature.

**Code execution container.** The sandbox in which Claude's code runs. Programmatic tool calling is built on these containers and needs the code execution tool at version `code_execution_20260120` or later. Container data, including execution artifacts and outputs, is retained for up to 30 days.

**Zero data retention (ZDR).** A data handling category for which programmatic tool calling is not eligible, because of that retention period of up to 30 days.

**HIPAA.** The second data handling category reported for the feature. The status here is also "not eligible." The ZDR status and the HIPAA status both apply to `/v1/messages` requests that use the `code_execution` tool.